`computer_toolset_20260801` and `browser_toolset_20260801`, the Claude API's computer use and browser use client toolsets, each declare a fixed group of member tools in one `tools` entry, and they handle optional properties differently from single tools. Neither supports `strict` or `input_examples`. For `allowed_callers`, `["direct"]` is the sole accepted value. `cache_control` belongs on the entry, whereas `defer_loading` is set member by member inside `configs`, with one value shared by all enabled members.

```json
{
  "type": "computer_toolset_20260801",
  "allowed_callers": ["direct"],
  "cache_control": { "type": "ephemeral" }
}
```

Leave `cache_control` off an entry whose members defer.